Every hour, a cron job at an aquarium-maintenance service zips up the dosing notes that its agent keeps for each tank, in case a bad edit needs undoing. Edits made and overwritten within the same hour never reach the zip files.

The notes sit in a Claude Managed Agents memory store (public beta, header `agent-memory-2026-07-22`), a workspace-scoped collection of small text documents that persists across sessions. Every mutation of a memory there creates a memory version: an immutable snapshot with the ID prefix `memver_...`. Because snapshots follow mutations rather than a clock, each edit is captured. These versions are the basis for auditing and for point-in-time rollback, and they accumulate for the lifetime of the parent memory. The Python SDK lists them like this:

```python
for v in client.beta.memory_stores.memory_versions.list(store.id, memory_id=mem.id):
    print(f"{v.id}: {v.operation}")
```